# On-call runbook: exceptions from a .NET service that calls Claude

Use this runbook when an alert names an exception raised through the Claude C# SDK. Classes are in `Anthropic.Exceptions` unless noted.

**1. Find the layer that failed.**

| Logged exception | Meaning |
| --- | --- |
| `AnthropicApiException` | Any error response |
| `AnthropicSseException` | An error event in a stream |
| `AnthropicServiceException` | Either of the two above |
| `AnthropicIOException` | Connection failure before a response arrived |
| `TaskCanceledException` (`System.Threading.Tasks`) | Client timeout: the SDK stopped waiting |
| `IOException` (`System.IO`) | Connection dropped in mid-stream |

The last two are .NET's own types. A handler for `AnthropicException` catches the first four rows and misses those two.

**2. Translate the class to a status.** `AnthropicBadRequestException` is 400, `AnthropicUnauthorizedException` 401, `AnthropicForbiddenException` 403, `AnthropicNotFoundException` 404, `AnthropicConflictException` 409, `AnthropicContentTooLargeException` 413, `AnthropicUnprocessableEntityException` 422, `AnthropicRateLimitException` 429, `AnthropicGatewayTimeoutException` 504, and `AnthropicOverloadedException` 529. `Anthropic4xxException` and `Anthropic5xxException` cover their whole ranges. For 402, or another status without a class, read `StatusCode` on `Anthropic4xxException`.

**3. On a 429, check catch order.** Each error code, a value naming one specific cause, has its own class. `AnthropicRateLimitException` also catches `Anthropic.Models.AnthropicEnforcedSpendLimitReachedException`, because a class catches its subclasses. The narrower spend-limit class belongs first. Python and TypeScript follow the same rule with `RateLimitError` and `EnforcedSpendLimitReachedError`.

**4. Work out whether the SDK already retried.** It obeys an `x-should-retry` header of `true` or `false` when the response has one. Otherwise connection errors, timeouts, 408, 409, 429, and 500 and above are retried. Services written in Go need separate attention, since the Go SDK retries some create methods in fewer cases.